**Keys of the `explore` format**

`--format explore` opens the interactive explorer of `ant`, the Claude API's CLI. The explorer is a TUI (terminal user interface) built for folding and searching large responses. Its controls are few:

- The arrow keys expand and collapse nodes.
- `/` starts a search.
- `q` exits.

```bash
ant models list --format explore
```

List and retrieve commands connected to a terminal open it by default, and the flag requests it explicitly.